**State machine question: does `budget_reached` go in my "terminal" bucket or my "waiting for input" bucket?**

Neither fits, so give it a third state. In Claude Managed Agents, an idle event with `stop_reason.type` `budget_reached` means the session paused at its spend cap. It isn't terminal the way `retries_exhausted` is, because the session can continue. It also isn't like `requires_action`, because no event that you send will resume it.

The state has two exits. One is a budget update: change the session's `budget` (typically by raising it) or remove it, and the session resumes. The other is to break out of the stream loop and treat the session as done. Unless your client intends to change or remove the budget, break.